Devon, a real estate agent, is following steps for moving his saved context into Claude, but he has found two sets of instructions with different buttons and can't tell which set applies to his account.

Claude has two versions of memory from chats, a new experience and a legacy one, and the Settings screen shows which is active. Devon is on the new memory experience if he sees Settings > Memory, or if the updated Settings layout shows a setting called "Generate memory from chats" in Settings > Your Claude. He is on the legacy memory experience if Memory appears in Settings > Capabilities, or if the updated layout shows a setting called "Generate memory from chat history."

The two setting names are close, so the ending is what to read: "from chats" means new, and "from chat history" means legacy.